**My mental model is one upload, one file. So if I remove a project's attachment with the Compliance API's Delete file endpoint, the user's upload is gone too?**

Not necessarily, because the one-file model is wrong for claude.ai's new projects experience. When a user attaches a file to a message in a project, the project holds its own copy of that file. Suppose someone attaches a spreadsheet: there is the spreadsheet as uploaded, and there is the project's copy.

Deleting the project's copy with Delete file can leave the file that the user uploaded. Deleting the entire project with Delete project can leave it as well. Both endpoints belong to the Compliance API for Claude Enterprise organizations and need the `delete:compliance_user_data` scope on a Compliance Access Key.